**User prompt events in Claude Cowork's OpenTelemetry stream**

User prompt events record the prompts that people submit to Claude Cowork, as part of OpenTelemetry monitoring on Team and Enterprise plans. What each record holds depends on content capture, which is set with the `otlpContentCapture` device policy. When content capture includes user prompts, the event contains the prompt's full text. Otherwise the prompt is still recorded, but without its text.